Structured outputs first appeared on November 14, 2025 as a beta providing guaranteed schema conformance for Claude's responses. It had two forms: JSON outputs for structured data responses, and strict tool use for validated tool inputs. At launch it was available for Claude Sonnet 4.5 and Claude Opus 4.1, and the beta header `structured-outputs-2025-11-13` enabled it. On January 29, 2026, the feature left beta on the Claude API for Claude Sonnet 4.5, Claude Opus 4.5, and Claude Haiku 4.5, while remaining in beta on Amazon Bedrock and Microsoft Foundry.